**OK, my `MessageAccumulator` has the whole streamed reply from Claude. Do I now run Jackson by hand to get my `BookList` object?**

There's no need to write that step yourself. In the Claude Java SDK, call `MessageAccumulator.message(Class<T>)` with your schema class once accumulation is complete. For a class like this one, the argument is `BookList.class`:

```java
static class BookList {
    public List<String> books;
}
```

The call takes the accumulated `Message` and converts it into a `StructuredMessage`. A `StructuredMessage` automatically deserializes the structured outputs JSON into the Java class that you passed. Timing is the one condition: the full response must be accumulated from the stream events first, so make the call after the stream has been collected, never midway through it.